While tidying her setup, a product engineer named Sunita sees a Claude Code add-on catalog called `healthcare`. It has no "claude" or "anthropic" in its name, and she can't tell how to classify it.

Claude Code calls these catalogs plugin marketplaces and sorts them by name into official, community and third-party tiers. The community tier has three names:

- `claude-community`
- `claude-plugins-community`
- `healthcare`

So `healthcare` is a community marketplace name. Claude Code accepts community names, like official ones, for marketplaces sourced from `github.com/anthropics/` repositories. A name that is on neither the community list nor the official list is third-party.

To see where each of her marketplaces was added from, Sunita runs:

```bash
claude plugin marketplace list
```

Community status doesn't describe what an individual plugin does, so she reviews any plugin from these marketplaces before installing it.